`claude-haiku-5-5` is the model ID that selects Claude Haiku 5.5 on the Claude API. The ID is fixed: it carries no date suffix, and no separate alias exists for it. When Messages API code migrates from Claude Haiku 4.5, this string takes the place of whichever older form the code used, either the dated `claude-haiku-4-5-20251001` or the shorter `claude-haiku-4-5`.

```json
{
  "model": "claude-haiku-5-5"
}
```